Tomás trains new hires in a shared services center and wants a single list of journal entry mistakes to put on a slide. He finds one in the journal-entry-prep skill, which belongs to the finance plugin in Anthropic's knowledge-work-plugins repository.

The skill lists 12 common errors to check for:

1. Unbalanced entries
2. Wrong period
3. Wrong sign
4. Duplicate entries
5. Wrong account
6. Missing reversal
7. Stale accruals
8. Round-number estimates
9. Incorrect FX rates
10. Missing intercompany elimination
11. Capitalization errors
12. Cut-off errors

Each comes with a short definition; wrong sign, for instance, is a debit entered as a credit or vice versa. The skill notes that it assists with journal entry workflows without giving financial advice, and that qualified financial professionals should review entries before they are posted.